On an HTTP 403 from a service account update in the Claude API, read `error.details.error_code` in the response body, since that field holds the specific error code. Alongside the general HTTP errors common to every method, the Update Service Account endpoint lists one code of its own, paired with status 403: `sandbox_egress_restricted`.